**Lab exercise: repair a first Claude API script in PHP**

*Task.* A trainee has an empty project, a terminal on which `ant auth login` has already been run, and the draft below. Decide what must be installed, whether the credentials are sufficient, and what is wrong with the request.

```php
use Anthropic\Client;

$client = new Client();

$message = $client->messages->create(
    model: 'claude-opus-5-6',
    max_tokens: 16000,
    messages: [
        ['role' => 'user', 'content' => 'Write a haiku about semicolons.'],
    ],
);
```

*Answer 1: installation.* Anthropic's official PHP SDK is published as `anthropic-ai/sdk`, and the install command names Guzzle beside it.

```bash
composer require "anthropic-ai/sdk" "guzzlehttp/guzzle"
```

*Answer 2: credentials.* The line `new Client()` is correct as written, and no key has to be passed in. The client reads the `ANTHROPIC_API_KEY` environment variable or another configured credential. An `ant auth login` profile is one such credential, so the trainee's machine is ready. On a machine with no profile, setting `ANTHROPIC_API_KEY` serves the same purpose.

*Answer 3: the request.* The mistake is `max_tokens`. In the PHP SDK, `messages->create()` takes named arguments, and the token limit is the camelCase `maxTokens`. The `model` and `messages` arguments were already right.

```php
$message = $client->messages->create(
    model: 'claude-opus-5-6',
    maxTokens: 16000,
    messages: [
        ['role' => 'user', 'content' => 'Write a haiku about semicolons.'],
    ],
);
```

The corrected call sends one user turn to Claude Opus 5.6 with an output limit of 16000 tokens.